**Q: Building an agent that passes screenshots, documents and tool output back and forth. Which of those can Claude's prompt caching actually store?**

A: Nearly all of it. In a Claude Messages API request, these elements are cacheable:

- Tool definitions in the `tools` array
- Content blocks in the `system` array
- Text blocks in `messages.content`, from user or assistant turns
- Tool use and tool result blocks in `messages.content`, in user and assistant turns
- Image and document blocks in `messages.content`, in user turns

Each can be cached automatically, with one top-level `cache_control`, or by marking the block with `cache_control`. An empty text block can't be cached, so don't use one as a placeholder for a breakpoint.